**Q: Claude Code background session says it isn't responding. How do I restart it without losing the conversation?**

In agent view, press `Enter` on the same row a second time. Claude Code stops the unresponsive process, restarts the session, and resumes the saved conversation. Nothing is stopped until you make that second press.

From the shell, `claude attach <id>` prints "Session isn't responding" and exits, so stop the session first and then attach:

```bash
claude stop <id>
claude attach <id>
```

This applies to background sessions that hold a conversation. A row running a shell command is different: Claude Code never restarts one for you, because a restart would run the command again.